**Does fallback credit refund the refused request?**

*I was under the impression that the token makes the refusal free, or maybe the whole retry. What does it pay for?*

Neither one is free. Fallback credit, a beta on Claude's Messages API (`fallback-credit-2026-07-01`), applies solely to the tokens that the refused request read from the prompt cache. On the retry to another model, that portion is charged at the cache read price rather than the write price. The refusal, and every other token in the retry, is billed as usual.

As an example, take 100,000 cached tokens and a fallback model whose input price is $5 USD per million tokens. Caching them again would cost $0.625 USD without the token and $0.05 USD with it. Cache read prices differ by model, so your figures may too.